To tell the plugin, server and tool apart in a Claude Code plugin's MCP (Model Context Protocol) tool name, count the underscores. A single underscore sits between plugin name and server name, and a double underscore comes right before the tool name. In the plugin-dev tool-usage reference, an Asana plugin with a server called `asana` therefore exposes its `asana_create_task` tool under the first name below, and an example plugin `myplug` with a `database` server exposes `query` under the second.

```
mcp__plugin_asana_asana__asana_create_task
mcp__plugin_myplug_database__query
```